Web search responses from Claude, Anthropic's AI assistant, depend for their quality on the underlying sources that Claude references. Checking the original content is therefore useful: it helps a user identify any information that might be misinterpreted without the full context. Anthropic's advice for working with web search results is to review the sources that Claude cites.